# Troubleshooting: "I can't open a pull request on the MCP specification repository"

**Situation.** You have filed issues and joined group discussions in the Model Context Protocol (MCP) project, and you now want to submit a pull request against the specification repository.

**Cause.** On that repository, pull requests are opened by Members. Having contributed in some form, whether through issues, pull requests, group discussion, documentation or help to others, makes you a Contributor. That role has no formal requirements and no minimum time, and it also grants no special access. Member, the role for established and active contributors, is the next one on MCP's Contributor Ladder.

**Checking your status.** Look at the member lists in the `modelcontextprotocol/access` repository on GitHub. Those lists are the roster of Members, and the project publishes no separate list to compare them with.

**What remains open to you as a Contributor.**

- Issues are open to everyone, and so are group meetings.
- Other MCP repositories are not bound by the specification repository's rule. Each sets its own pull request rules, so read the contributing guide of the repository you are targeting.

**What changes with Member status.** You join the GitHub organization with triage rights and can open pull requests on the specification repository. Issues and pull requests can be assigned to you, review commands such as `/lgtm` become available, and you are eligible to serve as a WG Lead (Working Group) or IG Facilitator (Interest Group).

**What comes with it.** A Member is expected to respond to assigned issues and pull requests, to help onboard new contributors when able, and to follow the Code of Conduct.